Farida is writing her first prompt that asks Claude to sort search results for an incident-report tool, and her draft runs the question and the passages together in one long paragraph.

This task is LLM-based re-ranking: Claude reorders retrieved documents by relevance to a question. The Claude Academy course "Claude with Amazon Bedrock" gives a typical structure. It opens with the task, wraps the question in `<user_question>` tags, puts each candidate in a `<document>` tag inside `<documents>` tags, and closes with the instruction:

```
You are tasked with finding the documents most relevant to a user's question.

<user_question>
What happened with INC-2023-Q4-011?
</user_question>

Here are documents that may be relevant:
<documents>
<document>Section 10...</document>
<document>Section 2...</document>
<document>Section 7...</document>
<document>Section 6...</document>
</documents>

Return the 3 most relevant docs, in order of decreasing relevance.
```

Farida fills in her user's question and the passages from her merged search results.